**Q: Has anyone actually gotten started on Replit without even owning a computer?**

Anthropic's Replit case study tells the story of a developer in India who built their first applications entirely from a phone. They used Agent 4, Replit's Claude-powered AI agent that creates software from natural-language descriptions. The developer earned enough to buy a laptop and, as of the case study, builds enterprise systems on the Replit platform. The case study does not name the person. It offers the story as an illustration of Replit's global reach, and it notes that for many of its users, opening Replit is the first time they have built software.